Nobody can predict which websites a genealogy research assistant will need, since each family trail leads to different archives and local pages. The developer's fixed list of permitted sites keeps falling short.

Claude Managed Agents environments have two networking modes. Under `limited`, `web_search` and `web_fetch` reach only the hosts in `allowed_hosts`, which suits jobs whose sites are known beforehand. When they can't be listed in advance, the alternative is `unrestricted`.

That mode is broader than it may look: it gives the whole sandbox full egress, meaning outbound network access, and not just the web tools. Secrets and sensitive files should stay out of the sandbox whenever it is used. Anyone configuring the environment on another person's behalf offers `unrestricted` together with that warning and leaves the choice to them. In either mode, the agent still needs `web_search` and `web_fetch` set to `enabled: true`.